**Environments Work endpoints for custom workers**

The Environments Work endpoints are what a custom worker calls directly to serve a Claude Managed Agents self-hosted sandbox (beta) on Claude Models on Google Cloud (Anthropic managed). You implement that worker yourself and give it the IAM roles and permissions required for environments. The work is necessary because the pre-built workers in the Python, TypeScript, and Go SDKs and in the `ant` CLI don't support this platform.